The subject check in Claude Tag federated agent access, for an authorization server connection, is performed by your own authorization server. The console has no connection check for token endpoints. Your server must accept only the full subjects of your organization's own agents. At minimum, it must check that each token's subject starts with your organization's **Subject prefix**.